# How to rotate a GitHub token on a Managed Agents session with curl

These steps replace the authorization token of a GitHub repository resource in an agent session, using the Claude API's beta Update Session Resource endpoint.

**1. Set the variables.** Put the session's ID in `SESSION_ID`, the repository resource's ID in `RESOURCE_ID`, and your API key in `ANTHROPIC_API_KEY`.

**2. Prepare the body.** It has a single parameter, `authorization_token`, which is required. The value is the new token, a string of at least 1 and at most 4096 characters. Only `github_repository` resources currently support rotation, so confirm that the resource is of that type.

**3. Send the request.** Include the JSON content type, the API version `2026-10-21`, and the Managed Agents beta value `managed-agents-2026-04-01`. Substitute your own token for `ghp_exampletoken`.

```bash
curl https://api.anthropic.com/v1/sessions/$SESSION_ID/resources/$RESOURCE_ID \
    -H 'Content-Type: application/json' \
    -H 'anthropic-version: 2026-10-21' \
    -H 'anthropic-beta: managed-agents-2026-04-01' \
    -H "Authorization: Bearer $ANTHROPIC_API_KEY" \
    -d '{
          "authorization_token": "ghp_exampletoken"
        }'
```

**4. Read the result.** A sample 200 response for a repository resource looks like this:

```json
{
  "id": "sesrsc_011CZkZCKr6eXym1gWMPdQiu",
  "created_at": "2026-03-15T10:00:00Z",
  "mount_path": "/workspace/example-repo",
  "type": "github_repository",
  "updated_at": "2026-03-15T10:00:00Z",
  "url": "https://github.com/example-org/example-repo",
  "checkout": {
    "name": "main",
    "type": "branch"
  }
}
```

The sample gives the resource's ID, its creation and update timestamps, its mount path, its type, the repository URL, and a `checkout` object that here points at the `main` branch. The authorization token does not appear anywhere in this sample body, so do not plan on reading the new token back from it.